**Q: I've saved token profiles from several eval runs. Which one do I plug in when pricing an unrun low-effort Claude candidate? The current winner's seems the obvious pick.**

Choose one banked from a low-effort cell. In a model × effort cost search, a candidate's projected cost is its tier's token prices times a measured token profile, and the profile has to match the candidate's effort. Your incumbent (the current passing configuration) is the wrong basis if it ran at a different effort, because its profile overstates the candidate by roughly the effort ratio. The error can flip a decision. In one measured case, a projection built on an incumbent at higher effort read 2.8× too high, and redoing it with matched effort showed the candidate as cheaper than the incumbent.